Evals for Agent Skills can show when general model capabilities have outgrown a skill, which Anthropic lists as their second important use after catching regressions. This applies mainly to capability uplift skills, those that help Claude do what the base model can't do or can't do consistently. If the base model starts passing the evals without the skill loaded, the skill's techniques may have been incorporated into the model's default behavior. In Anthropic's words, "The skill isn't broken; it's just no longer necessary."